A hardware retailer's product Q&A tool runs on Microsoft Foundry, using an Azure-hosted deployment of Claude Sonnet 5. Its developer plans to type the new model's name into the existing config and move on.

Foundry needs an extra step for Claude Opus 5.6. The developer creates a Claude Opus 5.6 deployment, then sends that deployment's name as the model ID. If the deployment is named `qa-opus`, that name is what requests carry.

Hosting changes too. On Microsoft Foundry, Claude Opus 5.6 is hosted only on Anthropic. When the current deployment is hosted on Azure, as this one is, the switch changes where prompts are processed. That applies to moves from Azure-hosted deployments of Claude Opus 5.5, 5 or 4.8, or Claude Sonnet 5.6, 5.5 or 5, and the retailer's architecture notes should be updated to reflect it.